Every morning a robotics startup's cleanup report summarizes which cloud sessions were removed the previous day, using a single query over that day. Rerunning last Tuesday's query later in the week returns more rows than the original report showed.

Late arrival is expected for `ccr_session_deleted`, the Compliance API Activity Feed type that records the deletion of a session in the cloud. It can show up hours or days after the Compliance API or the retention policy deletes the session's chat, yet its `created_at` is the deletion time. The report has to query older windows again and deduplicate on `id`:

```bash
curl --fail-with-body -sS -G \
  "https://api.anthropic.com/v1/compliance/activities" \
  --data-urlencode "activity_types[]=ccr_session_deleted" \
  --data-urlencode "created_at.gte=2026-04-01T00:00:00Z" \
  -H "x-api-key: $ANTHROPIC_COMPLIANCE_ACCESS_KEY" \
  -H "anthropic-version: 2026-10-21"
```

One gap remains however often the query runs: sessions deleted because a user deleted a scheduled task never get this activity.